**Q: I'm new to all this and about to write my first skill for an agent. I assume that whatever I write is locked to the company whose agent I built it for?**

Anthropic says otherwise. When it announced on Oct 22, 2026 that it had donated Agent Skills to the Agentic AI Foundation under the Linux Foundation, Anthropic stated: "A skill you write for one agent isn't tied to one vendor." Agent Skills is an open standard for giving agents specialized knowledge and workflows. What you would be writing is a folder with a SKILL.md file that teaches the agent a task, plus any scripts or reference material that the task calls for.